**Q: If the lookup connector is down, the ICD-10-CM Coding Skill falls back on the codes the model already knows, right? I figured a best guess beats no answer.**

No, the skill has no such fallback. When the ICD-10 Codes connector is unavailable, the ICD-10-CM Coding Skill stops and asks for the connector rather than coding from memory. That connector is bundled with the Claude for Healthcare plugin and handles all of the skill's code lookup.

The skill's README gives the reason: "unverified recall is the main source of stale-code-set errors." The skill is built to confirm every code against a current ICD-10-CM source so that post-2022 code-set changes are handled correctly, and coding from memory would skip that confirmation.